Talking points are one follow-up Claude can create after analyzing comparable deals from a connected CRM. It draws on approaches that worked in similar wins and turns them into preparation for the next sales call. The prompt can set the count and the tone, as in: "create 5-6 talking points I can use in my next call," followed by "Make these conversational—how I'd actually say them, not formal scripts."